**What's the `changes.json` file for in a PDF form-filling Agent Skill?**

It's the plan: an intermediate file holding the proposed updates, which gets validated before anything is applied to the PDF. Suppose the Skill asks Claude to update 50 form fields based on a spreadsheet. The workflow runs in five steps:

analyze → create plan file → validate plan → execute → verify

`changes.json` is produced in the second step and checked by a script in the third. Without that validation, Claude might reference non-existent fields, create conflicting values, miss required fields, or apply updates incorrectly. This arrangement is the "plan-validate-execute" pattern for Skills, and its aim is to catch such errors before the form is changed.